**Is there a way to get at my Yardi data from inside Claude?**

Yes. The Claude marketplace lists a plugin called Yardi Virtuoso, which carries the tagline "Real-time Yardi data & insights." Its listing says the plugin gives secure, real-time access to Yardi data and tools through Claude. That description covers two things, the data itself and a set of tools that Claude can work with. The words "secure" and "real-time" are the listing's own characterization of the access. On the marketplace page, the entry for Yardi Virtuoso includes an "Add to Claude" link.